An IT administrator, Beatriz, is reviewing how her company's developers sign in to their coding tool. She wants new hires to skip the screen that asks how to log in. She also finds an old note claiming that a proxy header can be filled in from the authentication token.

Two Claude Code releases bear on this. Version 1.0.32 added the `forceLoginMethod` setting, which bypasses the login selection screen, so that is the setting for her new hires. Version 1.0.37 removed the ability to set the `Proxy-Authorization` header via `ANTHROPIC_AUTH_TOKEN` or `apiKeyHelper`.

The old note describes behavior from before 1.0.37. As of that release, neither `ANTHROPIC_AUTH_TOKEN` nor `apiKeyHelper` set `Proxy-Authorization`, so Beatriz marks the note as out of date.